**Q: Can I get prompt caching on tool output with the Go tool runner? I don't see any way to reach the result wrapper.**

You can't reach the wrapper, but you can mark what goes inside it. The Claude API Go SDK's tool runner (beta, it automates the tool-call loop) has no hook for modifying the outer `tool_result` block. What it allows is `cache_control` on the inner content blocks your handler returns:

```go
func(ctx context.Context, input SearchDocumentsInput) (anthropic.BetaToolResultBlockParamContentUnion, error) {
	return anthropic.BetaToolResultBlockParamContentUnion{
		OfText: &anthropic.BetaTextBlockParam{
			Text:         fmt.Sprintf("Found 3 documents matching: %s", input.Query),
			CacheControl: anthropic.NewBetaCacheControlEphemeralParam(),
		},
	}, nil
}
```

Pass that handler to `toolrunner.NewBetaToolFromJSONSchema` after the tool's name and description. `SearchDocumentsInput` is your own input type.